Claude Sonnet 5.5 uses one of three model IDs, depending on the platform.

| Platform | Model ID |
| :--- | :--- |
| Claude API | `claude-sonnet-5-5` |
| Claude Models on Google Cloud (Google managed) | `claude-sonnet-5-5` |
| Claude Models on Google Cloud (Anthropic managed) | `claude-sonnet-5-5` |
| Microsoft Foundry | `claude-sonnet-5-5` |
| Claude Platform on AWS | `claude-sonnet-5-5` |
| Amazon Bedrock | `anthropic.claude-sonnet-5-5` |
| Amazon Bedrock (bedrock-runtime) | `global.anthropic.claude-sonnet-5-5` |

Only the two Amazon Bedrock options add a prefix to the plain ID.